**Q: The Linked billing exchange handed me an `access_token`. That's just a fresh token for my operator service account, right? I was going to use it for all my customers.**

That token isn't your service account's. In Claude Platform's Linked billing beta, the operator service account is the identity your back end uses to send requests, and it has a separate token. The `access_token` from the code exchange at `auth.claude.com` belongs to the customer who approved. It can bill that one customer and nobody else, and it works for up to 1 hour.

Store it as a secret. Do the same with the `refresh_token`, which you receive if you requested `offline_access` and which gets new access tokens.